An application on the Claude API that handles PDF, Word, Excel or PowerPoint files does not have to begin with a Skill written from scratch. Anthropic already provides packages of instructions and resources for common tasks with those documents. The same packages are available to people working on claude.ai and on some cloud platforms. They are called pre-built Agent Skills, in contrast to the custom Skills that developers create themselves.